**Q: Between requests I flip `output_config.effort` up and down depending on the task. Is that still the right way on Claude Fable 5.2 if I care about caching?**

There's a better mechanism. Effort is the parameter that controls how deeply Claude Fable 5.2 thinks. To adjust it in the middle of a conversation while keeping your prompt cache hits, leave `output_config.effort` alone from request to request and send a per-message effort message, which has `role: "system"`, to make the change.

Two conditions apply. Per-message effort is a beta feature, and only some platforms offer it, so confirm that yours does before you rework the code. If it does, and you are migrating from Claude Fable 5, move each between-request effort change into one of these system messages.